Dimitri maintains three Java services, each pinned to a different release of the Anthropic Java SDK. Product wants to try the 5.5 models, and he must work out which services need an upgrade for the SDK to include each one.

Support arrived one model at a time:

- `claude-opus-5-5` was added in version 2.65.0 (2026-09-22).
- `claude-sonnet-5-5` was added in version 2.66.0 (2026-09-28).
- `claude-haiku-5-5` was added in version 2.69.0 (2026-10-07).

A service on 2.66.0 therefore has the Opus and Sonnet additions but not Haiku, and 2.69.0 is the first release with all three. Setting 2.69.0 as the minimum across his services settles the question.

Version 2.65.0 of the Java SDK also brought inline tool definitions and MCP (Model Context Protocol) tool-list pinning (beta).